`"Effect": "Deny"` with two actions and one workspace ARN is the whole shape of the feature-lockdown policy for a Zero Data Retention (ZDR) sensitive workspace on Claude Platform on AWS:

```json
{
  "Version": "2012-10-17",
  "Statement": [
    {
      "Effect": "Deny",
      "Action": [
        "aws-external-anthropic:CreateBatchInference",
        "aws-external-anthropic:CreateFile"
      ],
      "Resource": "arn:aws:aws-external-anthropic:us-west-2:123456789012:workspace/wrkspc_01AbCdEf23GhIj"
    }
  ]
}
```

The statement stops new batches and new file uploads in that workspace, and only those. It has to be attached next to an Allow policy, for example `AnthropicInferenceAccess`, because it confers no permission.